# Worked example: showing what a Claude Enterprise plugin contains

An administrator wants a catalog page listing the contents of each plugin. The Plugins API, available to Claude Enterprise organizations, supplies this through `GET /v1/organizations/plugins` with the `read:plugins` scope. The list covers organization marketplaces and members' personal marketplaces. Suppose one plugin returns this excerpt:

```json
{
  "components": [
    {"type": "skill", "name": "summarize", "description": "Summarizes tickets."},
    {"type": "mcp_server", "name": "tickets", "description": null},
    {"type": "cli", "name": "tkt", "description": null}
  ],
  "reach": "remote"
}
```

The entries are already sorted. Types come in the order `skill`, `mcp_server`, `command`, `agent`, `hook`, `cli`, and entries of one type are ordered by name.

The meaning of `name` depends on the type. Here `tickets` is the MCP server's key in the manifest and `tkt` is the executable's name. A hook would show the event it runs on. MCP servers, hooks, and CLIs always have a `null` `description`, so the page leaves that cell empty. The whole `components` field is `null` when it was not recorded.

Everything shown belongs to the served version, meaning the one members receive. The same holds for `display_name`, `description`, `manifest_version`, and `content_scan`. `reach` takes `contained`, `privileged`, `remote`, or `null`, and declaring an MCP server or a CLI is an example of `remote`.

The catalog's header needs room for long text. A plugin's top-level `description` can be the complete description of one of its skills, not the manifest's text. An uploaded manifest allows 500 characters, but this value can then run longer, and it can disagree with `.claude-plugin/plugin.json` in the downloaded files.